**Two ways to link Claude Code to a JetBrains project**

The simplest way to get every Claude Code integration feature in a JetBrains IDE with the plugin installed is to type `claude` in the integrated terminal. Developers who prefer a terminal outside the IDE need one more step. They launch `claude` from the directory of the project open in the IDE, pick that IDE from a selection, and look for a confirmation such as `Connected to IntelliJ IDEA.` The command that offers this selection is:

```text
/ide
```